**FAQ for administrators running Claude Code on Bedrock, Vertex, or Foundry (May 2026 releases)**

*Can our developers use auto mode?*
Claude Code 2.1.158 (May 30, 2026) made auto mode available on all three platforms for Opus 4.7 and Opus 4.8. It was opt-in: set `CLAUDE_CODE_ENABLE_AUTO_MODE=1`.

*We disable telemetry. Does that turn off streaming tool execution?*
Version 2.1.154 (May 28, 2026) made streaming tool execution always enabled. It had previously been behind a feature flag, and the change covered Bedrock, Vertex, and Foundry as well as installations with telemetry disabled.

*How do developers reach the agents view from the keyboard?*
They press `←←`. Version 2.1.154 made that shortcut work on Bedrock, Vertex, Foundry, and with telemetry disabled.

*We collect telemetry. Can it show what a tool call contained?*
In version 2.1.157 (May 29, 2026), `tool_decision` events began to include a `tool_parameters` field with bash commands and MCP or skill names. The condition was `OTEL_LOG_TOOL_DETAILS=1`.

*A developer no longer sees the sandbox message at launch. Where is the status?*
Version 2.1.157 removed the startup banner that read "bash commands will be sandboxed". Two places still reported sandbox status: the `/status` command, and the moment a command was blocked.

*Which of these need configuration?*
Two do, and each is an environment variable:

```bash
export CLAUDE_CODE_ENABLE_AUTO_MODE=1   # auto mode, 2.1.158
export OTEL_LOG_TOOL_DETAILS=1          # tool_parameters, 2.1.157
```

The other changes came with the upgrade. Running `claude --version` shows which release a machine has installed.